**Avoiding overwriting a colleague's Claude Desktop change**

If a pipeline reads the Claude Desktop configuration through the Admin API and someone else edits it before the pipeline writes, an unguarded write simply wins as the latest one. The guarded form fails with `409` instead, after which the pipeline can read again and reapply its change. The guard is the `version` from the read, or `0` if no configuration has been saved so far, sent in the `desktop_config` write as `expected_version`.